A game studio generates character dialogue with Claude Models on Google Cloud (Anthropic managed). It keeps two workspaces, one for a prototype and one for a released title, in the same Google Cloud project. A developer who was given access for the prototype finds that he can call the API in the released title's workspace too.

This is how access works on that platform. A request names its workspace, the division of an organization that keeps resources apart, in the base URL. Permission comes from identity and access management (IAM) roles, and those are granted on the Google Cloud project. A role therefore applies to every workspace in that project.

So the base URL selects the workspace for each call, and the project-level role determines who may call. The developer's role reaches both workspaces because both belong to the project where it was granted.